The blocking half of the permissions for a ski-resort conditions chatbot is finished: a Deny on `CreateBatchInference` and `CreateFile` for its workspace on Claude Platform on AWS, the lockdown pattern for Zero Data Retention (ZDR) workspaces. What remains is choosing something that lets the bot answer, since a Deny-only policy grants no permissions.

Two Allow policies pair well with it:

- **`AnthropicInferenceAccess`**, an AWS managed policy. It applies to `Resource: "*"`, and its `Get*` and `List*` wildcards give read access to content in every workspace.
- **A custom single-workspace policy** allowing `CreateInference`, `CountTokens`, `GetModel`, `ListModels` and `GetWorkspace` (each prefixed `aws-external-anthropic:`) on the workspace ARN. It assumes SigV4 authentication; a principal using an API key needs a separate Allow for `CallWithBearerToken` on `"*"`.

With either choice, the Deny blocks creation only.